An escape-room franchise wants its staff agent to read incident tickets without a hand-pasted token. The developer logs in through the company's single sign-on and needs one raw HTTP request to store the access settings.

Self-hosted Claude Managed Agents offers workload authorization grants (beta), where the server obtains an OAuth token per agent. After declaring the MCP server on the agent, having the authorization server allow the agent and creating a vault, the developer adds a `wag` credential with cURL:

```bash
curl -sS --fail-with-body "$ANTHROPIC_BASE_URL/v1/vaults/vlt_011CZkZDLs7fYzm3hXhGLUvx/credentials" \
  -H "x-api-key: $ANTHROPIC_API_KEY" \
  -H "anthropic-version: 2026-10-21" \
  -H "anthropic-beta: managed-agents-2026-04-01,self-hosted-2026-12-01" \
  -H "content-type: application/json" \
  -d '{
    "display_name": "Tickets",
    "auth": {
      "type": "wag",
      "mcp_server_url": "https://mcp.example.com/tickets",
      "scope": "tickets:read"
    }
  }'
```

The ID in the path is the vault's own. Because this developer uses single sign-on, the `x-api-key` header is replaced with `Authorization: Bearer <token>`. If the response shows the scope missing or `null`, the credential is deleted and added again.